**Matching the cause of slowness to a second attempt**

Slow tasks on the Claude API can have different causes. Some stall, or happen to sample a slower run, and a fresh try may beat them. Others are inherently long, so a fresh try takes a long time as well. The first group is where starting a duplicate attempt at a deadline and keeping the quicker result is expected to pay off. That duplicate is known as a hedged request.